# Design note: credentials on SSH hosts for Claude Desktop Code sessions with Claude Platform on AWS

**Context.** Claude Desktop on 3P can run Code sessions on a remote host over SSH. With Claude Platform on AWS as the inference provider, the way the host gets a credential depends on the authentication method, the host's operating system and the app version.

**macOS and Linux hosts with AWS credentials.** Under AWS sign-in or an AWS profile, users of Claude Desktop 20.12914.0 or later sign in to AWS on each host. Earlier versions need a launcher on these hosts to supply the credential, so devices that haven't reached 20.12914.0 still depend on one.

**Windows hosts.** Code sessions on a Windows SSH host use an API key or a helper script, which is a script on the device that prints the key.

**Exposure of the key.** When there is no launcher, Claude Desktop passes the key to the SSH host. This holds for an API key stored in the configuration and for a key that a helper script prints. Once it is there, the same user account on the host can get it, and so can a root user.

**Recommendations.**

1. Prefer a helper script that prints a short-term key over the API key method, in which everyone shares one long-lived key. The script's absolute path goes in `inferenceCredentialHelper`, with `inferenceCredentialHelperWindows` as an optional path for Windows devices.
2. Put only hosts that the organization trusts in `sshHostAllowlist`.